The Claude for Legal `privacy-legal` plugin ships eight skills: `cold-start-interview`, `use-case-triage`, `dpa-review`, `dsar-response`, `pia-generation`, `reg-gap-analysis`, `policy-monitor` and `matter-workspace`. Each skill has a matching command formed with the `/privacy-legal:` prefix. The `dpa-review` skill, which reviews data processing agreements, is run this way, for example:

```
/privacy-legal:dpa-review customer-dpa.pdf
```